Some organizations want Claude's usage and engagement numbers inside their own reporting tools or dashboards rather than only in Claude's analytics dashboard. On an Enterprise plan, those metrics can be fetched programmatically, and they are the same ones the dashboard displays. The interface for doing so is the Analytics API, which the Primary Owner turns on for the organization.